An MCP server URL that contains a query or a `%`, or that isn't `https`, doesn't qualify for server-obtained per-agent OAuth tokens in self-hosted Claude Managed Agents. Neither does an MCP server on any transport other than streamable HTTP. Both rules, on URL and on transport, are prerequisites of workload authorization grants, the beta agent identity feature known as WAG.